**Need a paste-ready Rust snippet: new Claude Managed Agents session, async tools on, spending capped at $25.**

With the Anthropic Rust SDK, build the money value first, then the session parameters, then call the beta `create` method. The budget amount is a count of cents, which makes `"2500"` equal to $25.00.

```rust
let cap = BetaMonetaryAmount::builder().amount("2500").currency(BetaCurrency::Usd).build();
let params = SessionCreateParams::builder()
    .agent(&agent_id)
    .environment_id(&environment_id)
    .build()
    .async_tools(BetaManagedAgentsSessionAsyncToolsParams::enabled())
    .budget(BetaManagedAgentsBudget::limit(cap));
let session = client.beta().sessions().create(params).await?;
```

The snippet expects `agent_id` and `environment_id` from an agent and an environment that you created earlier. Keep the `.budget(...)` line in this request, since a session can't be given a budget afterwards. Among the cloud platforms' clients, these methods exist only on `platforms::aws` and `platforms::google_cloud`.